After handing several independent tasks to background sessions in Claude Code, you may want to know which ones are waiting on you. One screen answers that by listing all sessions with their states and indicating those that require input. That screen is agent view, which is a research preview, and this command brings it up:

```
claude agents
```